# Walkthrough: a rollout when the MCP tunnel is at its client limit

Suppose a Helm install of the Claude Enterprise MCP tunnel stack has to run at the tunnel client limit. Its rollouts need a strategy that stops an old pod before starting a new one. The operator also wants open calls to get two minutes to finish. Both values live under `gateway` in `values.yaml`:

```yaml
gateway:
  drainSeconds: 120
  strategy:
    type: RollingUpdate
    rollingUpdate: {maxSurge: 0, maxUnavailable: 1}
```

**Editing the file.** The existing `values.yaml` already has a `gateway` key that holds the proxy's `config`. The new lines go inside it. Pasting the block above at the end of the file would repeat the key, and Helm would keep only the last block, dropping the earlier one with no warning. After the merge, the operator applies the change.

**The old pod stops.** Its tunnel client gives open calls the time set in `gateway.drainSeconds` to end. This install allows 120 seconds. Left unset, the period is 60 seconds, and the highest permitted value is 300.

**The new pod starts.** With `maxSurge: 0` and `maxUnavailable: 1`, the replacement comes after the old pod has stopped.

**The risk with one replica.** When this strategy runs on a single replica, the cluster has no connection during the rollout. If the new pod can't connect, the cluster stays down. The operator should accept that outage before choosing the strategy, which is meant for installs that must run at the limit.